**Rejected names in `blocked_domains` and `allowed_domains`**

`blocked_domains` and `allowed_domains` on `web_search` and `web_fetch` in Claude Managed Agents (beta header `managed-agents-2026-04-01`) refuse these values:

- IP addresses: IPv4, IPv6, bracketed, or numeric shorthand such as `127.1`
- bare top-level domains or registry suffixes: `com`, `co.uk`, `gov.uk`
- single-label names such as `intranet`
- domains containing credentials or whitespace
- labels that start or end with a hyphen
- `localhost`, and hosts ending in `.localhost`, `.local`, `.internal`, `.localdomain` or `.invalid`

A site's domain name replaces an IP address, and a full domain such as `example.co.uk` replaces a suffix or single label.